A number between 10 and 100 sets how fast or how far a remote camera moves in the Zoom Meeting SDK. The default is 50, and raising the number makes the movement faster or larger. According to the Zoom plugin's `video-advanced.md` guide, the same range applies to all six movement calls. Panning sideways uses `TurnLeft` and `TurnRight`, tilting uses `TurnUp` and `TurnDown`, and zooming uses `ZoomIn` and `ZoomOut`. These calls are made on the `IMeetingCameraHelper` obtained for the participant whose camera is being controlled.

```cpp
// All movement methods accept range 10-100 (default: 50)
// Higher = faster/larger movement
cameraHelper->TurnUp(50);     // Tilt up
cameraHelper->ZoomIn(50);     // Zoom in
```